**Q: Setting up a help-desk agent on Claude Managed Agents that drafts replies and checks our help center. How few built-in tools can I get away with, and which need approval?**

Three tools, none requiring `always_ask`, the policy that holds calls for approval. In Python:

```python
{
    "type": "agent_toolset_20260401",
    "default_config": {
        "enabled": False,
        "permission_policy": {"type": "always_ask"},
    },
    "configs": [
        {"name": "read", "enabled": True,
         "permission_policy": {"type": "always_allow"}},
        {"name": "write", "enabled": True,
         "permission_policy": {"type": "auto"}},
        {"name": "web_fetch", "enabled": True,
         "allowed_domains": ["help.example.com"],
         "permission_policy": {"type": "auto"}},
    ],
}
```

Under `auto`, the server evaluates each call. That suffices for `write` and `web_fetch` here, since a customer's ticket could only steer the agent into changing sandbox files or opening help center pages. The `always_ask` in `default_config` covers the future: any tool you enable later without its own policy inherits it. Claude Managed Agents is in beta.